To bring a web user into a Zoom webinar, an app follows the three steps it would use for a meeting: `ZoomMtgEmbedded.createClient()`, then `client.init()` with `zoomAppRoot` and `language`, then the join call. The webinar ID is supplied as `meetingNumber`, and two fields relate to registration. The Zoom plugin's Meeting SDK webinars reference shows the final step, `client.join()`, with these parameters:

```javascript
await client.join({
  sdkKey: SDK_KEY,
  signature: signature,
  meetingNumber: webinarId,  // Webinar ID
  userName: 'Attendee Name',
  userEmail: 'attendee@example.com',  // Required for registration
  passWord: password,
  tk: registrantToken,  // If registration required
});
```